Over several years an events company has approved a new venue name for its Claude project label every time it booked somewhere new. Rafael's latest attempt to approve one more is turned away, though the name is spelled correctly and has never been used.

He has hit `too_many_listed_tag_values`, one of the Claude API's beta project tag errors, returned with HTTP status 400. It means the tag key, the label that holds the list of values, already has the maximum number of active values on that list.

Because the limit counts active values, the remedy is to archive some first, which is done in claude.ai's settings. Venues the company no longer books are natural candidates. A script can recognize the error by its `details` object, `BetaTooManyListedTagValuesErrorDetails`, which carries `error_code: "too_many_listed_tag_values"`.